`max_uses_exceeded` and `too_many_requests` are the two error codes of the Claude API's web search tool that concern search frequency. The first says Claude exceeded the maximum number of web search tool uses, which the optional `max_uses` parameter sets for a single turn. The second says the rate limit was exceeded. Both arrive as the `error_code` of an error object in a 200 response:

```json
{
  "type": "web_search_tool_result_error",
  "error_code": "max_uses_exceeded"
}
```

The `max_uses_exceeded` code covers direct calls. When Claude goes over the limit from code execution, the code execution run ends with an error.